An engineer newly added to the CI rotation opens a marketplace report full of labels and needs to know which ones demand action today and which can wait.

In anthropics/claude-plugins-community, the `owner-liveness-sweep` action checks the plugin marketplace's external github.com entries and sorts what it finds into six classes at three severities:

- Fails the run: `identity_changed`, where a recorded owner login now maps to a different GitHub account id.
- Reported: `owner_missing` (the login no longer resolves), `repo_moved` (the canonical repository name no longer matches the listed owner) and `repo_missing` (the repository no longer resolves).
- Info: `unbaselined` (a live owner not yet in the baseline of recorded account ids) and `baseline_orphans` (baseline owners whose entries have left the corpus).

A failed run therefore points him straight to `identity_changed`, while the other five classes leave the run passing.